**Reading `end_turn` after a resume**

Seeing `stop_reason` equal to `end_turn` on a resumed Claude API response means the turn needs no further requests. To assemble that turn, collect the complete blocks from each response. A text block that was cut off earlier arrives in full in the later response, with its pre-pause output already included alongside the continuation. This is how Resumable Messages, a beta feature that spans one assistant turn over several requests, delivers its result.